**Budget approval takes us until Monday. Can the paused runs just sit over the weekend, and would an interrupt freeze them more safely?**

Waiting that long is risky. In Claude Managed Agents (beta), a dynamic workflow run has a lifetime, 24 hours by default, and a pause at the session's budget might not stop that lifetime from passing. A run left paused can end with `timeout_error`. Sending a `user.interrupt` during the pause doesn't help: it ends no run, and because the runs are already paused, no second `workflow_run.status_idle` follows. Your code can't set the lifetime, and the agent can only make it shorter. To keep the work, raise or remove the budget before the lifetime runs out, which resumes the runs the budget paused.